The OpenText SDP server, a Model Context Protocol (MCP) server for OpenText delivery products that is listed as a plugin on the Claude marketplace, gives AI tools access to three kinds of content: the user's backlog, work items, and delivery data. Its listing states that this access is real-time and covers both reading and writing. The access begins once the server has been enabled.